**Limiting which hosts Claude's browser can reach**

To keep an automated browser on approved sites, define an allowlist of domains and apply it twice. The first enforcement point is the network layer. The second comes after any redirects, when the destination is compared with the list once more. Separately, deny loopback, link-local and private ranges, making an exception only for a task that requires them. In the Claude API's browser use tool, where the developer's application runs the browser, the post-redirect check goes in the handler for the `navigate` member tool.